You're about to create a certificate authority (CA) or issue a server certificate yourself for a Claude Enterprise MCP tunnel, and you learn that the tunnel was given a setup token earlier. Pause the certificate work. The token has to be revoked and the CAs on the tunnel checked before you continue. This order holds for either own-certificate option, "Your own CA" as well as "Your own server certificate".